`app-with-deps` is an export of the `@modelcontextprotocol/ext-apps` package that holds a self-contained browser build of about 300KB. The file is minified ESM (an ES module) ending in `export{…}`. Anthropic's `build-mcp-app` skill uses it from an inline `<script type="module">` block in an MCP-app widget by rewriting that export statement at build time into a global assignment, `globalThis.ExtApps={…}`, in which each exported name maps to its local name.

```ts
.replace(/export\{([^}]+)\};?\s*$/, (_, body) =>
  "globalThis.ExtApps={" +
  body.split(",").map((pair) => {
    const [local, exported] = pair.split(" as ").map((s) => s.trim());
    return `${exported ?? local}:${local}`;
  }).join(",") + "};",
);
```